A marketing lead at a small software company has survey results and market reports scattered across folders and can't settle on who the ideal buyer is. Section's marketing team handled a similar job, as Anthropic's case study describes. Section, an AI workforce transformation company, rolled out Claude for teams to its 25-person staff. Its marketers used Claude Projects to build what they called a "voice of the customer" repository, uploading survey data and market research into it. They then worked with Claude to hone the company's positioning and its ideal customer profile, the description of the customer the company most wants to reach.